A developer at a veterinary clinic is letting an AI model book appointments through the clinic's scheduling service. In trials the model keeps sending dates in the wrong shape and leaving out the pet's name, and he wants to know how to describe what each operation accepts.

Anthropic's mcp-builder skill, found in the anthropics/skills GitHub repository, is a guide for creating MCP (Model Context Protocol) servers, which let LLMs work with external services through tools. It says each tool needs an input schema, and it names the library by language: Zod for TypeScript, Pydantic for Python. The schema should include constraints and clear descriptions, and the field descriptions should carry examples.

For the booking tool, that means a date field with a constraint on its format, a plain description of what the date is for, and a sample date written inside that description.